**Can we link the AWS account to a scratch Anthropic organization as a dry run for Bedrock ZDR, then redo it properly?**

Avoid that, because you can't unlink an AWS account yourself. For zero data retention (ZDR) on Amazon Bedrock, link the account to the organization on the Claude API that holds your user profiles, and pick it before you request access.

If the Verification Portal reveals that the account is already linked to a different organization, what you do depends on where the profiles are. When that other organization holds your user profiles, request access in AWS again and sign in to it this time. When it doesn't hold them, contact your Anthropic account team.